Box's testimonial on the Claude Platform page reported that Claude Opus 5.5 used a third of the tokens Opus 5 did in Box's evaluations. Its answers were also 40% less verbose without losing accuracy. Box explained that speed and cost are a top priority for it because its customers use Box AI on enormous amounts of content.